To give Claude access to the ChEMBL Database, which holds quantitative binding and functional data for bioactive drug-like compounds against biological targets, a user can look in the Claude marketplace for the entry titled "ChEMBL". That entry, found at https://claude.com/marketplace/plugins/chembl-connector, presents the product whose full name is the ChEMBL Connector.